**Why does Claude run my tools one after another when the calls are independent?**

*My agent on the Claude API checks the weather for three cities, and the calls come one at a time. I send each result back as soon as it's ready, each in its own message. Is there something I'm missing?*

The way you send results is the likely cause. When Claude calls tools sequentially where parallel calls would be better, look at the formatting of your message history. A `tool_result` block is the content block that returns a tool's output to Claude, and multiple `tool_result` blocks belong in ONE user message, not one per turn. For your three cities, collect all three outputs and send the three blocks together in a single user message.